The founder of a recruiting software company has built prototypes with Claude Platform features, some of them in beta. Her company has since standardized on Google Cloud. She wants to know which of the two Google Cloud routes to Claude suits a team that intends to keep using every feature from the day it appears.

Claude Models on Google Cloud (Anthropic managed) is built for customers who want day zero access to all beta and generally available Claude Platform features. Day zero access means that new features and betas ship the same day they go live on the native Claude Platform. Anthropic says the offering is best for customers who want full Claude Platform feature parity, accessed through Google Cloud. On this path, which Anthropic announced as generally available on October 22, 2026, Anthropic operates the service and acts as the data processor.